# Handoff Memo: Parts of the Rust Agent Loop That Look Removable

To the next maintainer of our Claude Managed Agents client (Rust SDK, beta methods under `client.beta()`): three pieces of the stream loop seem like clutter, and each has a job.

**The `if` after the pattern.** `Permission` is our alias for `BetaManagedAgentsAgentEvaluatedPermission`, and `Event` for `BetaManagedAgentsStreamSessionEvents`. The arm `Event::AgentToolUse(call) if call.evaluated_permission == Some(Permission::Ask) =>` selects paused calls, while the others end up in `_ => {}`. Please don't replace the approval check inside it with a constant `true`. The answer belongs to a person or to a rule of ours, and an unwatched run denies.

**The map and the set.** Custom tools are the ones that our process executes, and two collections track their calls:

```rust
let mut approved = std::collections::HashMap::new();
let mut closed = std::collections::HashSet::new();

// Arms of the match inside the stream loop:
Event::AgentCustomToolUse(call) if closed.contains(&call.id) => {}
Event::UserCustomToolResult(result) => {
    approved.remove(&result.custom_tool_use_id);
    closed.insert(result.custom_tool_use_id);
}
```

`approved` stores each allowed call under its `call.id` until the server echoes our confirmation. `closed` records the calls that have a result. The empty arm sits above the main `AgentCustomToolUse` arm and skips them, because the server's result can arrive before the call does. The `remove` keeps an approved call from running once it has been answered.

**The mismatched key names.** They aren't typos. Inserts use `call.id`, the lookup on a `UserToolConfirmation` echo uses `tool_use_id` (that event also holds `result`), and a `UserCustomToolResult` uses `custom_tool_use_id`. All three refer to the tool call's ID.